Does the code depend on the region fallback that 0.x of the `anthropic` Python SDK had for Bedrock? That question applies to every Bedrock client when a project upgrades to 1.x, and it is answered by reviewing the places where the clients are created. Two constructors are involved, so the upgrade checklist should list every call to `AnthropicBedrock(` and every call to `AsyncAnthropicBedrock(`.